**My admin key has `write:claude_tag`, so my PHP rotation script can update anything on the Bundle, yes?**

No. Some credentials on a Claude Tag Bundle are read-only, and the Claude Tag API can neither update nor delete them. Credentials of a type that the API can't add are one example.

Check the flag before you attempt a change. In PHP and Java it is spelled `readOnly`, in C# and Go it is `ReadOnly`, and the JSON field is `read_only`. A value of `true` means that your script should skip the credential. These entries can appear because a Bundle's list includes credentials added outside the API. To remove a read-only credential, delete it in claude.ai. The Claude Tag API is a beta offered to Claude Enterprise organizations only.